Checking eligibility is the only permitted use of the list that Anthropic gives platforms for Enterprise Frontier Safeguards (EFS), and only those in the organization who need it for that job may see it. These limits come from its confidential status under the Agreement with Anthropic. Access opens once the platform has both approval and accepted EFS terms. From there, the platform works with the newest version, downloading every version a single time and recording the ID of that version of the EFS eligibility list.